**Porting guide: moving request ID code from the Anthropic Python SDK to Java or PHP**

The request ID is the unique value in the Claude API's `request-id` response header. Python code that records it does not translate line for line.

| Task | Python | Java | PHP |
| --- | --- | --- | --- |
| ID from an SDK error | `request_id` | `requestId()` | `getRequestID()` |
| ID after a success | `_request_id` on the response object | through `.withRawResponse()` | through `->raw` |
| Any other response header | `with_raw_response` | `.withRawResponse()` | `->raw` |

**The success path changes most.** Python, TypeScript and Rust place the ID on top-level response objects (`_request_id` in the first two, `request_id()` in Rust). Java and PHP do not, so the ported call must go through the raw-response accessor, the SDK's way of reaching the response headers. C# (`WithRawResponse`) and Go (`option.WithResponseInto()`) follow the same pattern, while Ruby relies on middleware.

**The error path is a rename.** If the port later spreads to more languages, the accessor is `requestID` in TypeScript, `RequestID` in C# and Go, `request_id()` in Rust, and `request_id` in Ruby.

**Other headers keep their approach.** Code that reads `anthropic-organization-id` or `anthropic-workspace-id` already uses the raw-response accessor in Python, so only the accessor's name differs in Java and PHP.

**Claude Platform on AWS adds a field.** Its responses hold a primary AWS request ID, `x-amzn-requestid`, next to the secondary Anthropic `request-id`. Read the AWS one through the same raw-response accessor and store both: CloudTrail indexes the AWS ID, and Anthropic support tickets use the Anthropic ID.